**`encrypted` and `legacy_binary` are narrower than they sound (Inference hooks)**

`encrypted` and `legacy_binary` are `reason` values under `sensitivity_labels.type` `unreadable` in a file frame, the upload request that Inference hooks sends to an AI security server (Claude Enterprise only; file checks are in beta). `encrypted` marks a file that is encrypted or rights-protected, but some such files don't give this reason. `legacy_binary` marks a file in an older binary Office format from which no Microsoft Purview label could be read. An old file whose label is readable gives the type `found` instead.